An active BioRender account and its login credentials are what a person needs to reach BioRender's templates and their own files from Claude. Any BioRender user who meets that condition is eligible, and signing in with those credentials authenticates the connection. In some workplaces there is an earlier step, because an admin must first turn BioRender on. These are the access rules for the BioRender connector in Claude.